A freelance developer named Tomás inherits a client's codebase and finds an odd configuration file. He wants to know who touched it most recently. The text of the file cannot tell him that, because the answer lives in the project's record of changes.

This is the gap that the GitKraken plugin for Claude is meant to close. According to its marketplace listing, the plugin lets Claude answer questions about a user's work from the actual Git history and issue trackers, instead of guessing from the currently open file. The listing says the agent "answers from what's actually in your history and your trackers, not what it can guess from the open file."

Tomás installs the plugin and types one of the listing's example prompts: "Who last modified this file?" The plugin gives Claude access to the commits that such a question depends on.